The error handler in a chess-coaching app looks for a single string to decide that a model is blocked by retention settings. It catches this 400 `invalid_request_error` from the Claude API:

```text
In order to access this model, your organization or workspace must have data retention enabled.
```

The API returns it when a model requires 30-day data retention and the organization's legacy zero data retention (Legacy ZDR) arrangement doesn't cover that model.

The handler misses one case. For Claude Mythos models, the same situation produces a 404 `not_found_error` instead of the 400. That 404 is ambiguous, because it can also mean that the organization has no access to the model. The developer therefore shouldn't treat a 404 from a Claude Mythos model as proof that retention is the cause. The first step is to ask the account team to confirm access, before turning on retention.